# Decision guide: Delete or Archive in the Anthropic Go SDK's beta services

When Go code has finished with a vault, a deployment, a session thread or a session resource, the available call depends on the object. These four beta services in anthropic-sdk-go do not share one set of methods.

| Object | Service | `Delete` | `Archive` |
|---|---|---|---|
| Vault | `client.Beta.Vaults` | Yes | Yes |
| Deployment | `client.Beta.Deployments` | No | Yes |
| Session thread | `client.Beta.Sessions.Threads` | No | Yes |
| Session resource | `client.Beta.Sessions.Resources` | Yes | No |

**For a vault, you have a choice.** `Delete(ctx, vaultID, BetaVaultDeleteParams)` issues DELETE /v1/vaults/{vault_id} and yields `*anthropic.BetaManagedAgentsDeletedVault`. `Archive(ctx, vaultID, BetaVaultArchiveParams)` issues POST /v1/vaults/{vault_id}/archive and yields the vault type itself, `*anthropic.BetaManagedAgentsVault`.

**For a deployment, use `Archive`.** Pass `deploymentID` and a `BetaDeploymentArchiveParams`. The SDK posts to /v1/deployments/{deployment_id}/archive and returns `*anthropic.BetaManagedAgentsDeployment`.

**For a thread, use `Archive` too.** With `threadID` and a `BetaSessionThreadArchiveParams`, it posts to /v1/sessions/{session_id}/threads/{thread_id}/archive and returns `*anthropic.BetaManagedAgentsSessionThread`. The thread service's only other methods are `Get`, which returns that same type for a thread ID, and `List`, which pages through the threads of a session ID. It has no `New` or `Update`.

**For a session resource, use `Delete`.** It takes `resourceID` as its only positional ID plus a `BetaSessionResourceDeleteParams`, sends DELETE /v1/sessions/{session_id}/resources/{resource_id}, and returns `*anthropic.BetaManagedAgentsDeleteSessionResource`. If the resource only needs inspecting or changing, `Get` and `Update` reach the same path by GET and POST. They also take just `resourceID` and their params, and they return `*anthropic.BetaSessionResourceGetResponseUnion` and `*anthropic.BetaSessionResourceUpdateResponseUnion`.